**How do I give Anthropic the CA for my MCP tunnel through the Admin API?**

I've got a tunnel under our organization and need to upload our CA cert. Which call does that?

**Answer:** In the Claude Admin API, that call is Create Tunnel Certificate: `POST /v1/organizations/tunnels/{tunnel_id}/certificates`. It registers a public CA (certificate authority) certificate for the tunnel whose ID you put in the path.

Know its status before you build on it. The endpoint is in beta and it is deprecated, so Anthropic will remove it once a migration window ends. Its successor is `/v1/tunnels` on the Claude API. If your code already calls the organization-level path, it keeps working while the window is open, but anything new should target `/v1/tunnels` instead.